FMP is a plugin listed in the Claude marketplace on claude.com. Its listing carries the short description "Comprehensive financial market data." The plugin supplies two kinds of financial data, real-time and historical, and it delivers both through a suite of tools. The marketplace page for FMP includes an "Add to Claude" link.